# Code review: classifying Claude Enterprise sign-out responses in Python

This helper interprets responses from the beta Admin API endpoint `POST /v1/organizations/users/{user_id}/sign_out`. It receives the HTTP status and the parsed JSON body.

```python
def next_step(role, status, body):
    if role in ("owner", "membership_admin"):
        return "skip"
    if status == 400:
        return "not enrolled"
    if status == 503:
        return "give up"
    return "done"
```

**The role check skips too much.** A `write:members` key can sign out owners, `membership_admin` members, and members whose custom roles can manage owners. It can even sign out the primary owner of another organization. Only this organization's primary owner is off limits, through the API and on the Members page alike, and that person signs out from their own account settings in claude.ai.

**A 400 has several causes.** The specific code sits in `error.details.error_code` of the standard Claude API error body. `organization_not_enrolled_in_beta` means the endpoint isn't available to the organization, and `cannot_sign_out_primary_owner` identifies the protected role. A plain 400 comes from omitting the `anthropic-beta` value, which the message names, or from a path ID without the `user_` prefix.

**A 503 calls for another attempt.** What ended stays ended, and resending finishes the job. Retrying is safe, and a request with nothing left to end returns 200.

```python
def next_step(status, body):
    if status == 200:
        return "done"
    if status == 503:
        return "resend"
    if status == 400:
        code = body["error"].get("details", {}).get("error_code")
        if code == "cannot_sign_out_primary_owner":
            return "ask the primary owner"
        if code == "organization_not_enrolled_in_beta":
            return "not enrolled"
        return "check beta header and user ID"
    return "inspect error"
```